Documentation lookups during sessions on Claude Code self-hosted runners (public beta, for Team and Enterprise plans) come from the built-in claude-code-guide agent and from pre-approved WebFetch requests. An operator tightening session egress can leave out the hosts behind them and lose nothing except those lookups. To keep them working, allow port 443 to `claude.com` and `code.claude.com`.